An identifier of the form `tdst_...` in the Claude API refers to a telemetry destination, an endpoint that receives an organization's OpenTelemetry spans. To look that destination up, place the string at the end of `/v1/organizations/telemetry_destinations/` in a GET request. In the beta Retrieve a Telemetry Destination endpoint this slot is the path parameter `destination_id`, and the path has no other parameter.